**Suppose one of Anthropic's automated safety pipelines decides to hold on to our content and no reviewer is involved. Does that slip past the log?**

It doesn't slip past. With Access Transparency enabled, a `cmek_preserve` event goes to your Compliance API Activity Feed whenever Anthropic preserves content beyond the standard retention window, whether a human reviewer or an automated safety pipeline initiated the preservation. The event exists to record that your content's retention state changed, and who changed it has no bearing on whether it is written.

Ordinarily, preservation comes after a human has reviewed the content. The `anthropic_access` event type works differently: it records only human views by Anthropic personnel, and automated processing does not generate it.